**Replacing the connection's secret**

An operations colleague has moved to another team, and Tobias, who administers a game studio's build servers, wants a new secret for the outbound link that lets Claude use the studio's internal tools.

In MCP Tunnels (private beta), that secret is the tunnel token, which cloudflared (Cloudflare's tunnel agent) receives as `TUNNEL_TOKEN`. To rotate it in a Docker Compose deployment, Tobias first edits `docker-compose.yaml` and increments `--token-version` in the `setup` service's command, for example from `--token-version=1` to `--token-version=2`. He then re-runs setup with a fresh API token, exports the new tunnel token and brings cloudflared up again:

```shell
read -rs API_TOKEN && export API_TOKEN
docker compose run --rm setup

export TUNNEL_TOKEN=$(sudo cat tunnel-data/tunnel-token)
docker compose up -d cloudflared
```

The API token and the tunnel token are different credentials. Tobias revokes the API token once rotation completes.